`client.getMediaStream()` is the call that gets the stream in a Zoom Video SDK session, and on Web it is only valid after `join`.

```
client.getMediaStream()
```

The session lifecycle reference in the partner-built Zoom plugin, part of Anthropic's knowledge-work-plugins repository, lists this timing as a common gotcha. In the reference's canonical order, getting the stream is step four, following client creation, `init` and `join`, and preceding the start of audio and video.